Before a project review, a construction manager gathers material by hand: a spreadsheet in his OneDrive, content on the project's SharePoint site, a Teams chat with the inspector and the details of an online meeting. He would like Claude to collect it instead.

Four read permissions in the Microsoft 365 connector for Claude Desktop match those sources. `Files.Read.All` reads files the member can open in OneDrive and SharePoint. `Sites.Read.All` reads SharePoint site content and files the member can open. `Chat.Read` reads the member's Teams chats, and `OnlineMeetings.Read` reads the member's online meetings. All four come pre-selected as **Default** under **Access** on the Claude for Government Config page's **Microsoft 365** card and need approval on the Microsoft Entra app registration. They are delegated permissions, so Claude sees only what the signed-in manager can already open.